**How to sequence a Claude Tag data agent rollout in Slack**

Anthropic's data team, writing on August 13, 2026, said that for teams that have already done the accuracy work from its earlier post (a governed semantic layer, skill files, and an evaluation suite), deploying Claude Tag in Slack is "mostly plumbing," but the order matters. Skills are markdown instruction files that Claude references when needed.

1. **Settle permissions.** Decide what the agent's service account can read before writing any agent code. The team's reason is that widening access later is much easier than clawing it back.

2. **Choose distribution.** Pick mounted-repo or skills-over-MCP. Then test freshness end-to-end: change a skill file and confirm that Claude Tag picks up the change within your SLA.

3. **Start telemetry on day one.** Log a structured event on the very first question, since month-old conversations will not be instrumented retroactively. Anthropic's event records the skill files loaded and their versions, any 👍/👎 reaction or correction from the user, and open data quality warnings on the tables involved. The team also prints those warnings in the answer's footer.

4. **Add the knowledge index when you can.** The warehouse answers *what*, while internal docs and incident feeds answer *why*. Connect them as soon as the data path is stable.

5. **Write analytics skills last.** Create the data-access skill first, and let real questions show whether co-workers need forecasting, cohort, or funnel skills.

When writing the skill that covers warehouse access, Anthropic's example is worth copying. Its warehouse skill devotes a section to how the agent connects (CLI, direct API, or an MCP server) and how each path authenticates. According to the team, the agent can then explain its own constraints and fail cleanly, instead of silently querying the wrong project or relaying an auth prompt to the wrong place.